One hour of minutes, one day of hours and one week of days: that is how much time the default bucket counts cover in Claude Platform's legacy usage report. In numbers, they are 60 buckets for `1m`, 24 for `1h` and 7 for `1d`. None of them is the ceiling, since the maximums are 1,440, 168 and 31 in the same order. Claude Console organizations meet these default limits on `/v1/organizations/usage_report/messages`, the usage endpoint of the legacy Usage and Cost API.